Two views of a Claude Tag channel's settings are available in the Claude API. One shows only the values stored on the Slack channel, with null marking a setting the channel leaves unset and inherits; this is the default. The other, requested with `include_inherited=true`, shows what is in effect after the settings levels above the channel are counted, and it returns 503 instead of resolving against a level that was unreadable. Both come in the `settings` field of the beta Get Slack Channel endpoint, GET `/v1/organizations/claude_tag/slack_channels/{id}`.